Season after season, a beekeeping advice agent builds up notes on each hive. Its developer reads that requests from locked-down sandboxes are being refused and wonders whether the agent will lose the use of those notes.

It won't. The agent runs on Claude Managed Agents (beta) in a cloud sandbox with `limited` networking, and the hive notes live in a memory store that is mounted for the agent. Mounted memory stores keep working, because the memory store restrictions apply only to Claude API calls.

What the developer should look for is sandbox code that changes memory stores through the Claude API at `api.anthropic.com`. A cleanup script that deletes a memory store by API call, for example, fails whether its key comes from the session's organization or from another one. Such calls move out of the sandbox before December 14, 2026, while the mount stays as it is.